**One passage, several sub-queries: formatting search output for the Claude API**

Imagine a search tool that runs three sub-queries and returns a separate list for each. A passage matching all three appears three times in one result, and every copy counts as Claude API input. A leaner format shows that passage once, notes which queries found it, and preserves the label by which the model cites it. This is deduplication of search results. First check how much of the input the repeats account for, because a small share does not justify the change.